How long does Claude Managed Agents (beta) keep the record of a session's conversation? It keeps that transcript until you delete it, since a session is a stateful resource. This persistence goes along with the feature's data retention classification: Claude Managed Agents is not eligible for ZDR, meaning zero data retention. Only self-hosted Managed Agents running under Legacy ZDR are excepted.